Omar runs a two-person landscaping business from spreadsheets and paper. Looking through the skills in Anthropic's Small Business plugin, he sees the word "Required" beside tools he does not own and assumes most skills are closed to him.

They are not. The plugin's connector map, the file that lists which outside tools each skill uses, states: "Every skill works with zero connectors." A connector marked "Required" is required only for the connected path, where the skill works through a linked tool. Each skill also has a zero-connector fallback, and that fallback is always available. Omar can run `cash-flow-snapshot` from a CSV upload, give `payroll-prep` a timesheet upload to get a validated run sheet, or paste email text into `inbox-manager`. The plugin's README says the same: skills work from a CSV export, a pasted email, an uploaded PDF or plain conversation.